A moving company's inventory-list app shows one banner, "setup problem," for two different refusals while linking customers' Claude organizations. Nobody can tell whether to fix code or configuration.

The pushed authorization request (PAR) and token endpoints of Claude Platform OAuth, a Beta Service, keep the two apart in the JSON `error` field.

`invalid_request` points at the request: a required parameter is missing or invalid. Examples are no `state`, no PKCE challenge, or a `user_profile_id` that isn't an active user profile in your organization.

`unauthorized_client` points at the app, which isn't set up for this request. It uses up no authorization code and revokes no refresh token, so the app has no reason to discard either because of it.

When `unauthorized_client` comes from the revocation endpoint, contact Anthropic support, or your Anthropic account team if you have one.